**Finance wants to know whether the Claude Sonnet 5 launch price was a temporary promo. Should I budget for it to go up?**

The launch rate did start out labeled as introductory, but it stayed. Anthropic released Claude Sonnet 5, the next generation of the Sonnet model family, on June 30, 2026, at introductory pricing of $2 / $10 USD per MTok (million tokens). On August 10, 2026, that same $2 / $10 rate was made the standard price. In API requests the model is identified as `claude-sonnet-5`. One thing to factor into a budget: Claude Sonnet 5 arrived with a new tokenizer that produced approximately 30% more tokens for the same text, with the exact increase depending on content and workload shape.